Giving a plugin's slash commands a consistent brand comes down to four elements in each command's output: a titled header, a line reading "Part of the [Plugin Name] suite", a "Need Help?" footer pointing to documentation, support and community contacts, and a closing "Powered by" line with the plugin's name and version, such as "Powered by Plugin Name v2.1.0". The plugin-dev plugin's command-development skill, in the anthropics/claude-plugins-official repository, lays out this template for distributed Claude Code commands in its marketplace-considerations reference.